At a game studio, every release of an internal Claude add-on means someone uploading files in claude.ai and adjusting who can use it. The build engineer wants the CI pipeline to do the publishing, the rollbacks and the cleanup.

For Claude Enterprise organizations, the Plugins API handles this with an Enterprise Admin API key that carries `write:plugins`. The scope grants every `POST` and `DELETE` endpoint of the API, so the pipeline can:

- create a plugin and create a new version of it;
- change the version members are served;
- delete a plugin;
- set and remove installation settings, which control who can use a plugin;
- set the default installation setting for a marketplace, the container that holds plugins;
- validate marketplace content.

A release step calls `POST /v1/organizations/plugins/{plugin_id}/versions`, and a rollback calls `POST /v1/organizations/plugins/{plugin_id}`. The scope excludes reads, and plugins in Git-synchronized marketplaces cannot receive uploads or be deleted through the API.